**Design note: how "AI Fluency for Creative Work" is sequenced**

The Claude Academy course "AI Fluency for Creative Work" is cumulative. It builds in stages, and every stage hands learners another tool to use on their own creative work.

**The opening lesson orients.** "Welcome to AI Fluency for Creative Work" comes first and contains a 5-minute video. Three objectives define it. Learners come to understand the intended audience and what the course will and won't do. They learn to recognize its central stance, which is to begin without AI and let analysis decide whether and how to opt in. They also learn to name the concerns that the course helps creators navigate.

**A baseline comes early.** The same lesson contains the Starting Position Snapshot, an exercise in which learners record in a few honest notes where they stand on AI before going further.

**The tools start in the second lesson.** The first analytical tool is the Creative Value Lens, which gives creators vocabulary for what their work is for. Because it arrives one lesson after the snapshot, the baseline reflects a learner's position before that tool has been applied.

**The last lesson looks back.** In the final lesson, learners return to the snapshot that they wrote at the start and see what changed. The exercise thus appears at both ends of the course, with the staged tools in between.